Getting another AI service's memories of you into Claude is a copy-and-paste job. You prompt the service you currently use to write out what it has stored, then go to Claude on the web or Claude Desktop and start an import, and finally paste in that text and submit it. These three steps make up Claude's built-in memory import flow, which is still in active development and may not successfully take in every memory.